The beta Skills API of the Claude API has four endpoints that work at the level of the skill itself. Create Skill is a POST to `/v1/skills`, and List Skills is a GET on that same path. Get Skill and Delete Skill both act on one skill, identified by the `{skill_id}` path segment, using GET and DELETE respectively.

```
POST   /v1/skills
GET    /v1/skills
GET    /v1/skills/{skill_id}
DELETE /v1/skills/{skill_id}
```